**What makes a tool call async in the first place?**

*Beginner question. I thought any tool call could get several results once I use async tools. My first result had only `content: "Working on it"`, and the second one failed with ``unexpected `tool_use_id` found in `tool_result` blocks``.*

The first result decides it. In the Claude Messages API, a `tool_result` without `status` is final, whatever its text says. Your call was therefore never async, and the second result has to be dropped.

To send more than one result, answer the call with a running result first:

```json
{
  "type": "tool_result",
  "tool_use_id": "<id of the tool_use block>",
  "status": "running",
  "content": "Working on it"
}
```

Claude doesn't see dropped output, but a later tool call can return it.